Letting a service post events to a Claude Managed Agents session on Claude Platform on AWS gives it more than `POST /v1/sessions/{id}/events`. The permission it receives also authorizes `POST /v1/sessions/{id}/resources` and `POST /v1/sessions/{id}/resources/{id}`, deletion of a session resource with `DELETE /v1/sessions/{id}/resources/{id}`, and archiving a thread with `POST /v1/sessions/{id}/threads/{id}/archive`. These calls show up in CloudTrail under the Data event type. They come together because the platform maps all five routes to one AWS IAM action, `UpdateSession`.